**How to test connector sign-up with Claude on your test server**

Sign-up from a connector, part of the signing in with Claude beta, normally begins in a dialog box where **Continue with Claude** adds `idp_hint=claude` to the authorization request that Claude sends you. On a test server, you add that parameter by hand.

Deploy your changes, then prepare two things: a browser that isn't logged in to your product, and a Claude account that appears on the test app's **Test users** list and whose email address has no account on the test server.

1. Using that Claude account, add the test server to Claude as a custom connector and connect it.
2. When the browser arrives at your authorization endpoint, append this to the URL and load it again:

   ```text
   &idp_hint=claude
   ```

   An endpoint that redirects immediately gives you no chance to edit the address, so copy its URL from the browser's network panel. If you built the optional **Continue with Claude** page, click its button.
3. Sign in with the Claude account. Claude's approval page should appear. After you approve, expect your sign-up steps, if you have any, and then your permission screen, where a person allows Claude to access their account with you. Confirm that your privacy policy and terms were shown before the account was created.
4. Allow access. You should land back in Claude with the connector connected. Remove the custom connector when you finish.

Passing this check doesn't enable the dialog box. It remains off for your listing until you test it and ask Anthropic to turn it on.